One check separates a finished outreach email from an unfinished one: could it be sent to any other prospect after swapping two words? If so, the draft is not ready. A template with the prospect's company name dropped in fails this check and should not be called personalized. Claude is given this standard by Anthropic's small-business plugin, in its grow-pipeline skill.